**Worked example: two delivery dates and a quantity range**

This example follows the rules of customer-inquiry-intake, a skill in Anthropic's Claude for Manufacturing plugin. Suppose a customer inquiry gives a required delivery of 3 November on page 1 and "week of 10 November" on page 2, and describes the quantity as "500 to 2,000 depending on the program".

**The dates.** Two places in the inquiry disagree, so the field goes into the ambiguous register, the skill's list of fields stated in contradictory ways. An entry there carries four things: the line, the field, every value found together with where it was found, and why the difference matters. The skill's reference file words this case as follows:

> *Required delivery: 3 November on page 1, "week of 10 November" on page 2. A week decides whether current shop load can absorb it.*

Claude is told never to choose between the two dates silently. The later value, the stricter value and the value in the more official-looking document are all ruled out as quiet tiebreakers. The choice belongs to the estimator. Further down the chain, the `quote-build` skill quotes against one of the values and names the other explicitly.

**The quantity.** The customer's wording here is a range, so the skill has Claude capture the endpoints, 500 and 2,000, and note that this is a range and not a set of breaks. A quantity break is a specific volume at which a price is quoted. Had the customer asked for pricing at 100, 500 and 1,000 instead, each of those three breaks would be captured as its own entry with its unit of measure. The note matters because a range and a set of breaks ask for different quotes.